**What survives when an MCP extension ends?**

The name, identifier and history all remain, and a reader finds the reason for the ending in a notice placed at the top. The repository outlasts any single extension in it: the Core Maintainers archive it once all of its extensions have been archived. The `experimental-ext-<name>` repositories are handled as one unit and archived whole. In SEP-3392, the Model Context Protocol's Extension Lifecycle process created on 2026-09-25, an extension in this state is called an archived extension.